**Q: I'm new to skills. If I ask Claude for a poem, or just to convert miles to kilometers, does discernment-nudge want it to add "check this" questions at the end?**

It doesn't. A skill is a folder of instructions Claude loads for a task, and Anthropic's discernment-nudge skill in the anthropics/skills repository tells Claude to skip its follow-up questions in both cases. For creative writing, including poems, stories, brainstorming and drafting copy, the user judges whether it's good and there is nothing to verify. Simple lookups, like unit conversions, definitions or "what year did X happen," are skipped because the answer is trivially checkable or not worth a reflection ritual. Casual conversation, such as greetings, small talk and opinion swapping, is exempt as well.